Two products share one engineering group at a software house that runs Claude in Microsoft Foundry: a contract-redlining tool and a new nurse-handoff summarizer that processes patient records. The group's lead asks which data arrangements are already active by virtue of being on Foundry.

Neither one is automatic there. Legacy zero data retention (Legacy ZDR), under which Anthropic does not store prompts or responses at rest after returning the response, with exceptions for law and misuse, is available to eligible customers on request and subject to Anthropic's approval. HIPAA readiness, the arrangement for protected health information (PHI), treats Claude in Microsoft Foundry as an eligible service when you meet the HIPAA readiness requirements for Microsoft Foundry. The handoff summarizer needs those requirements met. If the group wants Legacy ZDR for the redlining tool, it must request it and receive approval.